Data bound for the Claude API might be on a website, on disk, in memory or already in a `File` object. The Anthropic TypeScript SDK has an upload form for each. Remote content goes in as the `Response` from the built-in `fetch`, a disk file as an `fs.ReadStream` from `fs.createReadStream()`, in-memory bytes as the result of the `toFile` helper, and a web `File` as itself. All four are passed in the `file` parameter of `client.files.upload()`.

```typescript
const response = await fetch("https://somesite/file");
await client.files.upload({ file: response });
```